**Removing the built-in git workflow instructions**

Claude's system prompt in Claude Code includes built-in instructions for commit and PR workflows, and a user who wants them taken out has two ways to do it. One is an environment variable named `CLAUDE_CODE_DISABLE_GIT_INSTRUCTIONS`; the other is a setting named `includeGitInstructions`. Anthropic introduced both options in Claude Code 2.1.69.